"Does a chat tutor on a phone actually improve math learning, or do children just use it?" A graduate student in education policy asks this while reviewing evidence on AI tutoring. For Rori, the math tutor that Rising Academies built with Claude, Anthropic's customer case study points to outside research. School-based studies by researchers from the University of Oxford and JPAL showed Rori producing a 0.3 standard deviation effect size in math learning. An effect size of this kind expresses a gain in units of how widely scores vary. The case study describes the 0.3 result as equivalent to accelerating a year's worth of learning, and as progress beyond a typical school year.